**Q: `that session has not exited, but the connection to it was refused`. Claude Code printed this when Claude tried to reach my other session. Is it dead? Fix?**

The other session isn't gone. As the message says, it hasn't exited, but Claude Code's connection to it was refused. The fix is to ask Claude to try again later, for instance with "Try reaching that session again" once some time has passed. The recovery is the same whether you use the Claude Code CLI, the Desktop app or a cloud session, because all three wrap the same CLI.